**Why does it matter which Docker network my MCP servers use when I update a Claude Enterprise tunnel without a gap?**

The no-gap method for a single Docker Compose host runs a second Compose project beside the first, and that second project is given a Docker network of its own. For that reason the method is allowed only when your MCP servers don't use the first project's network.

If they do use it, deploy the change with a gap. Edit `config/`, then recreate both containers together from the install's deployment directory:

```bash
docker compose stop tunnel-client &&
  docker compose up -d --force-recreate mcp-proxy tunnel-client &&
  sleep 5 && docker compose logs mcp-proxy
```

On this path the host accepts no new requests until open calls end and the new tunnel client connects.